**Keeping per-user MCP results out of other users' hands**

A `resources/read` result that depends on who is authenticated, or a list that the server filters differently for each user, contains user-specific data. In the Model Context Protocol (MCP), caching of that kind of response is limited to the client of the user who requested it, and a shared cache such as a multi-tenant API gateway MUST NOT deliver it to someone else. Servers express this by setting the `cacheScope` field to `"private"`, as specified in SEP-2549 (created 2026-04-09, status Final, preserved as a historical record).